Claude Sonnet 3.7, with the model ID `claude-3-7-sonnet-20250219`, is a retired model. Anthropic retired it on February 19, 2026, and all requests to it return an error. The recommended upgrade is Claude Sonnet 4.6. Researchers who need to keep working with Claude Sonnet 3.7 can request ongoing access through the External Researcher Access Program.